# Scenario: An In-House Team Handles an Acquisition and a New Country

Consider a legal department whose company is buying a business and also planning to expand into another country. The team has enabled the corporate-legal, employment-legal and commercial-legal plugins from Anthropic's Claude for Legal, and it divides the work by plugin.

The acquisition goes to corporate-legal. The target's documents are in a virtual data room (VDR), and the deal lawyer has three diligence commands available. `/corporate-legal:tabular-review` gives each document its own row, with a citation in every cell. `/corporate-legal:diligence-issue-extraction` goes through the VDR documents and extracts issues per the house thresholds. `/corporate-legal:material-contract-schedule` builds the disclosure schedule of material contracts.

The expansion goes to employment-legal, where one skill, international-expansion, backs both relevant commands. The employment lawyer starts planning for the new country with `/employment-legal:expansion-kickoff`. As the project moves forward, `/employment-legal:expansion-update` updates its status.

Each of the three plugins also includes a command for managing matter workspaces at the practice level:

```
/corporate-legal:matter-workspace
/employment-legal:matter-workspace
/commercial-legal:matter-workspace
```

The diligence table, the disclosure schedule and the expansion plan are all drafts for attorney review. The attorneys using the plugins, not the plugins and not Anthropic, are responsible for the legal positions taken in their work product.